An eval run in the `/claude-api hillclimb` flow, which improves a Claude-powered app through repeated rounds of scoring and change, has to record four things for every case. They are the full transcript, the `model` field, the `usage` field and the grade dict. The `usage` record covers input, output and cache token counts. A runner that prints only one aggregate score falls short of this requirement, however accurate that score is.